`.diagnostics(...)` attaches a `DiagnosticsParam` to a Claude API request in the Anthropic Java SDK, enabling cache diagnostics on the non-beta endpoint, `client.messages()`. The first turn passes a `null` cast to `String`, because an uncast `null` makes the call ambiguous. Each later turn passes the id of the previous message. The cached block is marked with `CacheControlEphemeral`.

```java
// first turn
.diagnostics(DiagnosticsParam.builder().previousMessageId((String) null).build())

// later turns
.diagnostics(DiagnosticsParam.builder().previousMessageId(previous.id()).build())
```